A geometer notices that one helper wrote half of a promising argument before being cut off. She would like the next attempt to benefit from that work without inheriting any mistakes in it.

The math-proof plugin's `/math-proof:siege` skill handles this with an added paragraph in the worker prompt. After a wave, a batch of questions, the bookkeeping script's `answers` command reports each query's status. When Claude launches a query that the wave's latest `answers` run reported "partial", the new worker's prompt points to the unfinished answer DIR/{Q}.partial.md, where DIR is the run directory and {Q} the query file stem.

The worker is told to read that file after the task file, "use whatever in it you can check yourself, trust none of it as established," and write its own complete answer to DIR/{Q}.answer.md, ending with the line `=== END OF ANSWER {Q} ===`.